Open questions are how Brand Voice, Tribe AI's plugin for Claude Cowork, handles ambiguity that it can't resolve. It surfaces them for team discussion in cases such as conflicting documents, missing guidelines, or a divergence between the brand as stated and the brand as practiced. Every question comes with an agent recommendation, so the README describes the result as a "confirm or override" interaction rather than a dead end.